While reviewing her logins to Claude for Government, a budget officer noticed that the rows described different ways of getting in, and she wondered why a colleague could ask for a link in his inbox while she could not.

Each row on the **Sessions** tab of the Claude for Government web portal shows how that sign-in was established. The methods include these:

* **Single sign-on**: the user authenticated through the agency's identity provider.
* **Device pairing**: a sign-in from a Claude application was approved in a browser, which links that application to the account.
* **Email link**: a one-time link was sent to the user's inbox and followed.

Email link sign-in is restricted to Primary Owners and tenant administrators. Her colleague is a tenant administrator and she holds neither role, which explains the difference.